A customer can have Anthropic bill them for the Claude usage they generate inside OpenArt, the AI video agent listed on the Claude Marketplace. The option is open if the customer's Claude Platform organization is billed directly by Anthropic, in which case the customer links that organization in OpenArt. The feature is in beta, and OpenArt supports it under the name linked billing.